Suppose your agent reads a folder of local files and you are moving it to Claude Managed Agents (beta). Pointing at the folder's path is no longer the mechanism. Upload the files through the Files API and mount them as `resources` (`Resources` in C# and Go) on the session. These session resources do the job that two Claude Agent SDK options did with local paths: `cwd` and `add_dirs`, the second of which TypeScript spells `additionalDirectories`.